Reading an older Claude API capacity contract, a finance or platform lead should find two throughput amounts, one term length and one model. The throughput amounts are per-minute token counts, stated separately for input and for output. The term is a number of months, and the model is one particular version. An agreement with these four parts is a Priority Tier commitment, which belongs to the legacy service tiers feature and cannot be newly purchased from Anthropic.